Priya is the only product lawyer at a mid-sized software company. Generic launch checklists keep flagging things her company has always accepted, and they treat the issues that really stop a release as routine. She wants help that reflects how her own team decides.

The Product Counsel Plugin, named `product-legal` in Anthropic's claude-for-legal GitHub repository, is built for that. It covers four product legal workflows: launch review, marketing claims review, feature risk assessment, and fast "is this a problem?" triage. All of them rest on a risk calibration that the plugin learns from the company's actual launch review history. The result reflects what blocks a launch at Priya's company, not what would block one generically. She builds that calibration by running the setup interview:

```
/product-legal:cold-start-interview
```

What the plugin produces afterwards is still a draft for attorney review.